A marketing manager uploads a package to Claude that applies the company's brand guidelines to presentations, then tells her designers it's ready. Within the hour two of them reply that they can't find it anywhere in their own lists.

Nothing has gone wrong with the upload. The package is a custom Skill, a folder of instructions, scripts, and resources that a user or organization creates for a specialized workflow. Custom Skills that a user uploads to Claude aren't visible to colleagues until that user shares them. The manager sees hers under Customize > Skills in the left sidebar, alongside Anthropic's built-in Skills, but uploading alone doesn't show it to the designers.

To let the team see it, she has to share the Skill. The same rule lets her refine a draft Skill before any colleague sees it.